For a coding course, an instructor is building a sample project: a trivia-night question generator whose agent calls back to a student's server instead of being polled. She adds a reference card with a row for each part of the platform the project touches, and is unsure whether the callback part needs its own HIPAA entry, separate from the agent itself.

One entry covers both. The callbacks are webhooks, a sub-feature of Claude Managed Agents, and Managed Agents is not eligible for HIPAA. That status applies to all Managed Agents sub-features, so webhooks can't be listed as eligible on their own. The exception for self-hosted Managed Agents under Legacy ZDR belongs to zero data retention (ZDR), a separate row, and is not attached to HIPAA. The card should also note that webhooks are in beta on every model, on the Claude API and Claude Platform on AWS, and require the header `managed-agents-2026-04-01`.